**Could someone show a minimal Python loop that chats with Claude and summarizes when the history gets big?**

This uses on-demand compaction, a Claude API beta. `QUESTIONS` is your list of user messages and `SYSTEM` your system prompt.

```python
import anthropic

client = anthropic.Anthropic()
COMPACT_AT_TOKENS = 2000
history = []
for turn, question in enumerate(QUESTIONS, start=1):
    history.append({"role": "user", "content": question})
    response = client.beta.messages.create(
        model="claude-opus-5-6",
        max_tokens=8192,
        system=SYSTEM,
        betas=["compact-2026-09-04"],
        messages=history,
    )
    history.append({"role": "assistant", "content": response.content})

    conversation_tokens = response.usage.input_tokens + response.usage.output_tokens
    if conversation_tokens > COMPACT_AT_TOKENS and turn < len(QUESTIONS):
        summary = client.beta.messages.create(
            model="claude-opus-5-6",
            max_tokens=16000,
            system=SYSTEM,
            betas=["compact-2026-09-04"],
            messages=history,
            compaction={"type": "summarize"},
        )
        if summary.stop_reason == "compaction":
            history = [{"role": "assistant", "content": summary.content}]
```

Output tokens count because the next request resends the reply. The compaction call runs only when another turn remains, with the same model and system prompt. The 2,000 limit is deliberately low so that a short chat compacts; set yours near your real input budget.